A law clerk proofreading an advertising review sees a reference precise down to a subsection letter and assumes that such exactness makes it trustworthy. The marketing-claims-review skill, part of the `product-legal` plugin in Anthropic's claude-for-legal repository, takes the opposite view for citations drawn from model knowledge. According to the skill, pinpoint citations carry the highest fabrication risk. It names specific subsection letters, CFR subpart references and case paragraph numbers as examples.

The skill has Claude mark these citations with their own tag, `[verify-pinpoint]`, which is separate from its other two model-knowledge tiers, `[settled]` and `[verify]`. Its instruction for this tier is that the citations "should ALWAYS be verified against a primary source." The clerk should therefore check each citation tagged `[verify-pinpoint]` against the primary text before anyone relies on it.